**Worked example: following a handoff into Model Builder**

Suppose a platform team runs two managed agents from Anthropic's repository anthropics/financial-services: `pitch-agent`, which turns comps, precedents and an LBO into a branded pitch deck, and Model Builder, whose template lives in `managed-agent-cookbooks/model-builder`. The trace below shows what happens when the first invokes the second.

**The request.** `pitch-agent` is the calling agent, and it issues a `handoff_request`.

**The routing.** The script `scripts/orchestrate.py` routes that `handoff_request` to Model Builder. The path is the same when the caller is `earnings-reviewer`, the agent that goes from an earnings call and filings to a model update and a note draft.

**The build.** Model Builder covers DCF (discounted cash flow), LBO (leveraged buyout), 3-statement and comps (comparable companies) models, so an LBO falls within its range. Whichever kind is wanted, the model is built as a file artifact. The leaf worker `builder`, one of the agent's three subordinate workers, writes it to `./out/model.xlsx`.

**The check.** After the file is written, the `auditor` worker re-checks its ties and balances. The `auditor` works with `Read` and `Grep` alone. It has no `Write` or `Edit` tool, since `builder` is the sole holder of both, and it has no connectors to CapIQ or Daloopa.